**Q: Surely Anthropic gets at least a short snippet of the conversation when Enterprise Frontier Safeguards flags something?**

It doesn't. In the architecture of Enterprise Frontier Safeguards zero data retention (EFS ZDR) for products built on Claude, Anthropic receives safety correspondence and monitoring metadata, and it never receives inputs, outputs, or excerpts. Automated safety systems write safety data to storage in the cloud account of either the customer or the company building the product, and they read it from there for monitoring. Reviewing Safety Cases, the flags raised about potential risks, falls to the storage owner, meaning whichever of those two parties holds the storage.